**Measuring whether a prompt change helped**

Deciding by subjective impression whether a revised prompt produces better code can be replaced with a number. Run the evaluation after adding code-based grading (format and syntax checks on generated code), refine the prompt, and see if the result improves. The first result carries no verdict on its own; the useful signal is improvement over it. The Claude Academy course "Claude with Google Cloud's Vertex AI" calls that first result the baseline score.